`write:claude_tag` is the scope that allows changes to Claude Tag Bundle credentials, the stored secrets that Claude uses to call outside services from Slack. Its counterpart, `read:claude_tag`, covers reading them. Both are scopes on the Enterprise Admin API key that you place in the `ANTHROPIC_API_KEY` environment variable. A job that only reads, such as a report on which credentials a Bundle holds, needs `read:claude_tag`. The Claude Tag API that checks these scopes is a beta available to Claude Enterprise organizations only.